**The `environment_id` path parameter of Get Environment**

`environment_id` is the only path parameter of the Claude API's beta Get Environment endpoint. Its type is string, and it tells the API which environment to retrieve. The value fills the last segment of the route `GET /v1/environments/{environment_id}`. With the sample ID `env_011CZkZ9X2dpNyB7HsEFoRfW`, the request line becomes:

```
GET /v1/environments/env_011CZkZ9X2dpNyB7HsEFoRfW
```

No second path parameter is defined for this endpoint.